A credit analyst once traced a wrong growth rate back to a subtotal that had been added incorrectly three steps earlier. He wants to know how an AI-built earnings preview guards against the same chain of errors.

The `earnings-preview-single` skill, from the S&P Global plugin in Anthropic's `anthropics/financial-services` repository, has a Calculation Integrity Rule. It applies to any multi-step calculation: implied quarterly figures from annual guidance, LTM (Last Twelve Months) P/E, y/y growth rates and segment y/y changes. Each step must be written out explicitly, and each intermediate result verified before the next step uses it. If the report states A + B + C = X, X has to be checked before it enters a later formula.

The skill says the report is wrong if the appendix shows a sum that does not equal its stated components. When in doubt, it says to recompute from raw data rather than reuse a previously calculated intermediate.